Someone at a plant could install a community-built MCP server in the belief that it had been checked. The Claude for Manufacturing plugin guards against that by having Claude name any third-party or community server that a search turns up and mark it as "unofficial, not recommended". The server therefore appears in the report, but with the warning beside it. This instruction belongs to the search rung of Step 12, Connector options, in the plugin's `onboarding` skill.